So that a non-lawyer does not mistake a flagged best guess for a checked fact, uncertain assertions are pulled together at the end of the AI impact assessment. An entry records the statement made, the doubt about it, and its importance to the assessment. The list is titled "Things I'm not certain about — ask your attorney to confirm before relying on this:", and it is prescribed by aia-generation, a skill in the ai-governance-legal plugin of Anthropic's claude-for-legal repository.